Git support in self-hosted Claude Managed Agents leaves out four things. Agents can't use SSH, can't use Git LFS, can't push tags, and can't delete branches. Repositories are attached by HTTPS URL with an access token, and agents can push to the branches you allow. Check your repositories against the Git settings and limits before relying on them in a session.